**Claude's lesson plans sometimes end mid-sentence. What are my options once I detect that?**

There are two causes to detect and two ways to respond. In the Claude Messages API, `stop_reason` is `max_tokens` when the response reached your `max_tokens` limit, and `model_context_window_exceeded` when it filled the model's context window. Claude 4.5 and later models can return the second value, while earlier models need the `model-context-window-exceeded-2025-08-26` beta header.

One option is to append a notice so the teacher reading the plan knows it is incomplete. The alternative is to continue generating from the point where the response stopped. If a request enables Resumable Messages (beta), follow that feature's steps for these stop reasons instead.